`max_tokens: 0` is the current way to pre-warm the Claude API prompt cache, meaning to write a cache entry before the first real request. It replaces the older `max_tokens: 1` workaround and improves on it in three ways. No single-token reply has to be discarded, no output tokens are billed, and the intent of the request is unambiguous. The normal cache-write charge on `cache_creation_input_tokens` still applies.